**Troubleshooting: a federation issuer will not archive**

This entry covers failed calls to the Claude API's Archive Federation Issuer endpoint, `POST /v1/organizations/federation_issuers/{federation_issuer_id}/archive`. The endpoint archives a federation issuer, which is an external OIDC identity provider registered as trusted by the organization.

*The request was sent with an Admin API key.* That type of credential does not work for this call. Authenticate with an OAuth access token that has the `org:admin` scope. There are two ways to get one: the command `ant auth login --scope org:admin`, or a workload identity federation rule.

*The response is HTTP 400.* Check whether a federation rule still references the issuer. A single live rule, one that has not been archived, is enough for the archive request to be rejected. Archived rules do not count toward this condition. Since an existing rule cannot be switched to another issuer, the remedy is to archive the referencing rules first or to recreate them against a different issuer.

*The response is HTTP 403.* Read `error.details.error_code` in the response body. The endpoint has one error code of its own, `sandbox_egress_restricted`, which comes with status 403 and appears as the value of that field.

*The response is some other error.* Any Claude API method can return the general HTTP errors, and this endpoint is no exception, so a failure will not always be one of the cases above.